**Task budgets (beta) compared with a homemade token countdown on Claude Sonnet 5.5**

Task budgets, in beta, add a countdown similar to the token or budget countdown some harnesses append after tool results. They haven't been seen to make Claude Sonnet 5.5 misread text as prompt injection. A homemade countdown can, because it places text right after the tool results on every tool call, so omit it from interactive sessions where users can type mid-turn. Should the misread appear while a task budget is set, run the session without the budget as a test.